Priya maintains a billing service and keeps a spreadsheet of bugs that reached production. She wonders how many an automated review would have stopped, but replaying old changes by hand would take days.

The `/eval-builder` command in Claude Code does this replay. It builds an eval, a repeatable test that runs Claude Code's `/code-review` command on old pull requests from the repository's Git history and checks whether the review would have caught their bugs. Priya sees which past bugs `/code-review` misses, and Claude helps her write rules in `REVIEW.md` so that it catches more of them.

She opens Claude Code in a terminal at the repository root and enters:

```text
/eval-builder
```

The command is in public beta. It needs Claude Code v2.1.346 or later and a Claude subscription, and it does not support API keys.